**The `base` module for MCP prompts**

`base`, imported from `mcp.server.fastmcp.prompts`, supplies the message types used by prompt functions in a Python Model Context Protocol (MCP) server. A prompt is a pre-built instruction template offered to clients. `base.Message` appears in the function's return annotation, as `list[base.Message]`, and `base.UserMessage` wraps the prompt text as a user message.

```python
from mcp.server.fastmcp.prompts import base
```